**We launched on Claude this morning. Cost analytics for today shows no rows and `data_refreshed_at` is `null`. Is our traffic not being recorded?**

That response means no data has landed yet for any part of the range you requested. It says nothing about whether you spent money, so don't treat it as zero.

The beta Usage and Cost Analytics API (`/v1/organizations/analytics/usage` and `/v1/organizations/analytics/cost`) runs behind live traffic. Data typically shows up within 4 hours, and the delay can reach 24 hours. Every response includes `data_refreshed_at`, which marks the point where complete data ends.

In code, handle this pair as "not available yet" and query again later:

```json
{"data": [], "data_refreshed_at": null}
```

The snippet shows only the two relevant fields.